The Claude Android app lists advanced reasoning among its features. By this, Anthropic means that Claude can help users tackle complex problems. Its July 16, 2024 announcement offered two examples: analyzing contracts while traveling, and conducting market research to prepare for a meeting. The claim is Anthropic's, made at a launch that gave Android users access to Claude 3.5 Sonnet.